**Zoom Probe SDK upgrade checklist: renderer targets and diagnostic paths**

The Zoom plugin's safe upgrade checklist for the Zoom Probe SDK includes two validation items about how the SDK runs. The first says "Validate all renderer targets in your browser matrix", the browser matrix being the set of browsers you test against. The second says "Validate both full diagnostic completion and early stop path." The checklist is part of the partner-built Zoom plugin for Claude in Anthropic's knowledge-work-plugins GitHub repository.